The plugin upload for Claude Tag, found in organization settings, accepts two archive types: `.zip` and `.plugin`. Each archive can be up to 200 MB. Its contents have to be a Claude Code plugin, meaning a package that bundles one or more skills, which are instructions that teach Claude how to use a tool or follow a process. The 200 MB cap is separate from the 512 MiB archive limit that applies when a skills repository is synced from GitHub.